A newsletter platform lets editors send a campaign to every subscriber by chat. Its safety check is home-made: Claude asks "Ready to send?", and the next message with the `user` role unlocks the send tool. One afternoon a background link check finishes, and the send tool unlocks although the editor typed nothing.

The link check runs as an async tool on the Claude API, meaning the application answered the call with a running result and delivers the output later. After Claude ends its turn, those late results travel in a `user` message that the application writes. That message must not be counted as the user's approval of a risky call.

Claude's response to it can call tools or end the turn again, so a call to the send tool is possible right then. Enforce the approval in the application's own code, based on what the editor actually did.